**Two MCP tunnel installs live in the same cluster. One CA fingerprint should cover both, shouldn't it?**

Don't assume so. When you list the certificate authority (CA) fingerprints in use on a Claude Enterprise MCP tunnel, print one for each install, including installs that share a cluster or host and installs that are stopped.

On Helm, use each install's own name and cluster context. On Docker Compose, print from each install's own deployment directory. A host that you added to a Docker Compose install uses the CA of its first host.

Completeness matters because this list decides what an Owner may revoke, and revoking a CA still in use makes that install's requests fail immediately. For a research preview tunnel, the procedure applies on release 3.0.0 or later only.